**Our sync job re-sends every field, including `organization_role: admin` on an account that already has it. That's a no-op, so a federated token should be allowed?**

It isn't allowed. A token minted through Workload Identity Federation (WIF) acts as a service account, and on the Claude Admin API it cannot set `organization_role` to `admin` on any service account, whether new or existing, and even when the account is `admin` already. Drop that field from the job's request for such accounts. To set the role, use an interactive token, meaning one from your own login that acts as a user, or use the Claude Console. Human admin management is off limits too: a federated token cannot invite, change, or remove admins of your organization.